**Q: Hi, I'm new to the Claude Agent SDK for TypeScript. After my agent publishes a page with the Artifact tool, how do I get the link? And can I tell whether it replaced something that was already published?**

Both answers are in the tool's output, typed as `ArtifactOutput` in the TypeScript Agent SDK. For the publish action, the `Artifact` tool returns `url`, the address of the published page, and `path`, the local path that was published.

To detect a redeploy, read the optional boolean `updated`. It's set to true when the publish redeployed an existing artifact. Look at `warnings` as well, an optional array of strings holding any advisories raised at publish time. The relevant part of the publish shape looks like this:

```typescript
{
  url: string;
  path: string;
  warnings?: string[];
  updated?: boolean;
  // other optional fields omitted
}
```